Four fallback models in one list earn a 400 error from the Claude API, because a list holds three entries at most. A failure like that is different in kind from a refusal that was never retried, and different again from a reply written by a surprising model. Sorting a problem into one of these groups shows where to look, and here the place is the request's own configuration, which the API validates against every named model before the first one runs. The group is errors on the `fallbacks` field, under troubleshooting for server-side fallback (beta).